**Q: Just checking: an individual Pro subscription is enough to try Claude Science, yes? And my colleague on a Team plan can use it too?**

Yes, Pro is one of the supported plans. Claude Science is in beta on five Claude plans: Pro, Max, Ultra, Team and Enterprise. Your colleague's plan is covered too, but with one extra step, because Team and Enterprise users need their admin to enable Claude Science first. Until the admin has done that, the admin is the person your colleague should ask.